**Q: Can Claude Code's self-hosted Agent Proxy have a cloud identity of its own? If it does, I assume sessions only get read-only access through it?**

It can, but that assumption is wrong. You can give the self-hosted Agent Proxy its own AWS or Google Cloud identity and use it from entries in the proxy's secrets file.

By default, sessions can make any call that the identity has permission for on the hosts the entry lists, and that includes writes and secret reads. Apply the AWS or Google Cloud permission limits before you add the entry. They rule out administrator-level roles, IAM management, and compute rights where the proxy, a runner, or the orchestrator is hosted, and they restrict secret reads to the secrets the proxy reads.